Finding out what one subagent in a Claude Code dynamic workflow was asked to do, which of its recent tool calls failed or are still running, and what it returned means drilling from the `/workflows` progress view into a phase and then into that agent. The screen reached is called the agent detail. It also shows task statuses when the agent maintains a task list. For the complete prompt and result text, plus each call's input, press `Enter` to expand it. Even when expanded, a tool call shows only the beginning of its result.